`suppress_notification` is an option on the approve and deny calls for spend limit increase requests in the Claude Enterprise Spend Limits API. By default, Anthropic emails the member when their request for a higher spend limit is approved or denied. Passing `suppress_notification: true` suppresses that email. It is useful when, for example, the organization's own system already notifies the member of the decision.